**Software price estimates through the Claude marketplace**

Someone who wants software price estimates, company information or product catalog data in Claude can find a plugin for that purpose in the marketplace on claude.com. The plugin supplies Vendr software pricing insights, and it does so through tools built for the Model Context Protocol, abbreviated MCP. It is listed under the name Vendr Software Pricing Tools.